Developers who want to handle a Claude Opus 5.6 refusal from their own side of the Messages API have two tools: a retry they write themselves, or the middleware in the SDK. The choice of retry model matters for fallback credit (beta), which covers the models permitted as fallbacks, namely `claude-opus-4-8`, `claude-opus-5`, and `claude-opus-5-5`. This pattern goes by the name client-side fallback, and its alternative is the beta server-side fallback.